The tres-wallets-upload skill in the TRES Finance plugin for Claude Code narrows the `ParentPlatform` enum (the TRES list of platforms) to on-chain platforms by exclusion. It carries a local heuristic list of exchanges, custodians and banks, including BINANCE_EXCHANGE, COINBASE, KRAKEN, FIREBLOCKS, BITGO, ANCHORAGE and CHASE. Any platform not on that list is treated as an on-chain wallet requiring a standard blockchain address. The heuristic is not the authoritative record: the live list of supported exchanges is fetched in Step EX-1 of the skill's Exchange Flow.